**Q: Where does patient-by-patient data go in a protocol drafted with Anthropic's clinical-trial-protocol skill?**

Section 9.4.8 of the skill's Step 4 reference (anthropics/healthcare repository) has individual participant data listed in appendices rather than summarized in tables. The listings cover:

- demographics
- adverse events (AEs): all AEs, plus separate listings for serious AEs (SAEs), AEs leading to discontinuation, and deaths with narratives
- concomitant medications
- laboratory data, including CTCAE (Common Terminology Criteria for Adverse Events) grade
- efficacy endpoints
- protocol deviations

Sorting is by treatment group, then subject ID, then visit or date. These listings support the summary tables and analyses, are available for regulatory inspection, and enable identification of individual participant patterns.